Three tools go into every request from a veterinary clinic's scheduling bot, written in Go for Claude Sonnet 4.6: one for screen control, one for shell commands, and one for editing files. The developer assumes that each needs its own opt-in flag and goes hunting for three header values.

Only one is needed. The bot declares `computer_20251124`, an earlier, beta version of Claude's computer use tool, and that tool alone requires a beta header. The bash and text editor tools in the same request need none.

In the Go SDK, he puts `computer-use-2025-11-24` in the `Betas` field and calls the Messages API through the beta namespace rather than the standard client. The C# SDK also spells it `Betas`, Java uses `.addBeta()`, Rust uses `.add_beta()`, and the other SDKs use `betas`. The older `computer_20250124` version works the same way with `computer-use-2025-01-24`.